**`skills.s3_mount.s3_uri`**

`s3_uri` is the read-only string that gives the S3 folder behind a mounted folder of skills. It lives under `skills.s3_mount` in `anthropic_beta_bedrock_agent`, the Anthropic Terraform provider's data source for a Managed Agents agent on Amazon Bedrock. Two rules govern its format: the value ends with exactly one trailing `/`, and any `{session_id}` in it is returned as written.

```
skills.s3_mount.s3_uri  (String)
```